Sending an AI one prompt as a command differs from holding a sustained conversation in which context and understanding come to be shared between the person and the AI. Claude Academy's Teaching AI Fluency course wants students to move from the first habit to the second. The name it gives to the practice that makes this shift, from single prompts to continuing exchanges, is the Description-Discernment loop.